**Q: I recall that Stripe and Cisco both commented on Anthropic's Enterprise Frontier Safeguards, and that Stripe plans to hold its own logs. Do I have that right?**

You do. Stripe said that Enterprise Frontier Safeguards (EFS) would enable it to use frontier models with added protection against misuse. It added that EFS "will also let us retain conversation logs in Stripe’s AWS environment, with access and review governed by Stripe’s security controls."

The statement from Cisco addressed adoption more broadly. It said that keeping enterprises in control of their data without abandoning frontier-model safety "is critical to broader adoption of advanced AI in security-sensitive organizations like Cisco."